Rafael runs Claude Code sessions on his newspaper's own machines through a self-hosted runner. A build script inside those sessions calls `claude -p`, and his log tooling expects that inner run to share the outer session's ID and transcript. After an upgrade the tooling no longer finds what it expects, and he wants the old behavior back.

Claude Code 2.1.317 added an environment variable for this case, `CLAUDE_CODE_DISABLE_NESTED_SESSION_ID`. He sets it to `1` on the self-hosted runner:

```bash
export CLAUDE_CODE_DISABLE_NESTED_SESSION_ID=1
```

With the variable set, `claude -p` run inside a session uses that session's ID and transcript, as in earlier versions of Claude Code.